Marisol runs a small bakery and uses Claude to draft supplier emails and seasonal menus. Her brother, a bookkeeper, told her that he sends Claude far more messages in a day than she manages before she has to stop, and she assumed that something was wrong with her account.

A likely explanation is that the two of them are on different plans. How many messages a person can send to Claude varies with the Claude plan, and there are six plans: Free, Pro, Max, Ultra, Team and Enterprise. Marisol should first confirm which of these she has, then read the usage information that the Claude Help Center publishes for that plan. The plan is only one influence. Message length, attachment size, model choice and similar factors also affect usage limits, so the kind of work she sends matters as well.